**Model, prompt, tools, MCP servers and skills belong to the agent, with one exception**

Five settings in Claude Managed Agents (beta header `managed-agents-2026-04-01`) are part of the agent definition: `model`, `system`, `tools`, `mcp_servers` and `skills`. They are not top-level fields of the request that creates a session. When a single session needs different values, such as its own system prompt, those values are nested inside the session's `agent` object and stay local to that session. The shape that permits this is `{type: "agent_with_overrides", id, version?, ...}`.

```json
"agent": {
  "type": "agent_with_overrides",
  "id": "agent_abc123",
  "version": 4,
  "system": "Focus on the auth module only."
}
```